Building in a terminal, checking the result in a browser, and debugging while Claude directly reads console errors and the state of the page's Document Object Model (DOM) form a workflow that Anthropic announced on December 18, 2025. By Anthropic's account, no feature of its Chrome extension had been requested more. The workflow comes from an integration between Claude Code and Claude in Chrome.